**Q: I've worked with C2PA before. On which Claude platforms should I expect files to carry that metadata? Every cloud that hosts the models?**

Not automatically. Content Credentials, Claude's signed C2PA provenance metadata, are added at the point when Claude creates a file. They therefore apply only where a platform offers Claude's file generation features. Those places are the Claude apps and the Claude Platform (API), including Claude Platform on AWS and Claude in Microsoft Foundry.

This is narrower than Claude's other marking technique. Embedded text watermarks are applied at the model level, so supported models carry them through AWS, Google Cloud, and Microsoft Foundry. For a Content Credential, the platform must offer Claude's file generation, and the file must be a supported type such as a PNG or JPEG.